Some tests send a sampling argument and verify nothing except that it reached the outgoing Claude request. On the `anthropic` Python SDK 1.x these tests lose their subject, because `temperature`, `top_p` and `top_k` are gone from the Messages method signatures. The forwarding check still has value, so the fix is to change what it asserts on instead of deleting it. Any parameter that 1.x still accepts will serve, and four fitting ones are `stop_sequences`, `max_tokens`, `metadata` and `service_tier`.